The Secret `cma-environment` carries the three values that the Claude Managed Agents dispatcher needs on Kubernetes: the environment key, the environment's id and the base URL, which is `https://api.anthropic.com` or a custom base URL. The dispatcher is the only pod that mounts it.

```sh
kubectl -n cma create secret generic cma-environment \
  --from-literal=ANTHROPIC_ENVIRONMENT_KEY="$KEY" \
  --from-literal=ANTHROPIC_ENVIRONMENT_ID="$ENV_ID" \
  --from-literal=ANTHROPIC_BASE_URL="https://api.anthropic.com"   # or your custom base URL
```